A flight-rebooking agent showed two symptoms at once. Some replies stopped mid-sentence, and whole jobs still used far more tokens than the ceiling the developer thought he had set.

Both trace back to how `max_tokens` works on the Claude API. It is a hard limit on thinking (Claude's reasoning before answering) and text combined, so a low value can be used up largely by reasoning and cut off the answer. It also covers one request only. In a tool loop, where the agent checks seats, then fares, then baggage rules, every request gets its own `max_tokens`, and the job's total can exceed any single limit.

He should raise `max_tokens` enough to fit thinking plus the reply, and add a task budget, which tells Claude how many tokens the agent loop has. The budget paces the job as a target and doesn't cap it.